Is this returning person new, or do they already have an account with you? After they approve on Claude's page, your connector's authorization server answers by looking up `sub` first and the email address second, and a matching address can mean they need to log in first. Before the lookup, it locates Claude's request through `state`, checks `iss`, exchanges the code and validates the ID token. When nothing matches, your privacy policy and terms come before account creation. Together these make up the "Sign the person in" step of sign-up with Claude (beta).